Roughly 500 years of engineering work had gone into the original app, and a rebrand of that size normally runs well past a year. Those figures, from Anthropic's case study, explain why a conventional timeline would have stretched one company's 2026 plan over years. For a business known for early moves into social investing and crypto, such a delay would have made it a late arrival to AI. The company facing that timeline was etoro, the social trading and investing platform.